**Choosing, training, improving: three Ultralytics YOLO skills compared**

Among the agent skills in the Ultralytics YOLO plugin on the Claude marketplace, three deal with arriving at a model: yolo-models, yolo-training and yolo-tuning. All three apply both in Ultralytics Platform and in code, but each answers a different question.

| Skill | Use it when | What its description names |
|---|---|---|
| yolo-models | Choosing or comparing Ultralytics models | Model family and size |
| yolo-training | Training, fine-tuning or validating YOLO models | `model.train()`, `yolo train`, `yolo val`, remote metric streaming |
| yolo-tuning | Improving or comparing YOLO models, or running hyperparameter search and autotraining | Platform experiment comparison, a systematic improvement playbook |

The yolo-models skill addresses which model to pick. Its family options include YOLO26, YOLO11 and YOLOv8, along with YOLO-World, YOLOE, RT-DETR, YOLO-NAS and the group of SAM, SAM2 and FastSAM. Size is a choice among the letters n, s, m, l and x.

For the run itself, yolo-training is the match. It lists three places where the work can happen, namely Platform, cloud GPUs and local code, and it covers settings such as epochs, batch, imgsz and devices.

Two points invite confusion. First, fine-tuning is listed under yolo-training despite the similar name of yolo-tuning, which instead holds hyperparameter search (a search across training settings) and autotraining. Second, "comparing" appears in the descriptions of both yolo-models and yolo-tuning. In yolo-models it sits beside picking a family and size, whereas in yolo-tuning it sits beside Platform experiment comparison and the improvement playbook.